**I'm new to trial paperwork, so forgive me if this is basic. In a protocol drafted with Anthropic's clinical-trial-protocol skill, people who enroll have to agree to their samples being kept for later research, don't they?**

No, that agreement is optional. The skill's guidance for Section 10.4, Future Use of Stored Specimens and Data, treats consent for future research as a separate choice. It appears either as its own section of the informed consent form (ICF) or as a separate consent form. A participant can consent to the study itself and decline future use of specimens and data. The choice is voluntary, and declining has no impact on the person's participation in the study.